Inheriting a colleague's work, a developer at a podcast network opens the claude.ai settings for the link to its private episode-archive server and sees a **Beta** badge. He assumed the job was a routine version bump.

For a Claude Enterprise MCP tunnel, which connects a private Model Context Protocol (MCP) server to claude.ai as a custom connector, migration covers two different cases. One is upgrading the release of the tunnel stack, the containers running in the company's network. The other is leaving the claude.ai research preview.

The badge points to the second case. A research preview tunnel's page shows a **Beta** badge or **Beta token**, or lacks a **Connect tokens** section. Organizations in the preview already have the **Tunnels** page, but they still have to ask their Anthropic account team for access before they upgrade, quoting the organization ID from **Organization settings > Organization and access**.